An audit of a Claude Platform MCP tunnel (research preview) can ask two questions. Can cloudflared or the proxy connect to anything missing from the tunnel's network requirements? If so, a Kubernetes NetworkPolicy, or host firewall rules under Compose, should block it. Does any MCP server offer tools or data beyond its purpose? If so, the extras should be removed. These checks correspond to the practices of limiting network reach and limiting MCP server scope.